Priya runs a small tea company and wants to know whether the name she picked for a new blend is already taken by someone else. She already does much of her planning in Claude and would prefer to check the name there too, without switching to a separate program.

Haloo Trademark Clearance fits this need. It is a listing in the Claude marketplace that connects Claude to Haloo for trademark clearance workflows, meaning the work of checking a proposed mark for conflicts with existing ones. The listing describes its offer as "Full trademark clearance search, direct in Claude." Priya can open the listing, choose Add to Claude, and then ask Claude to run a clearance search for her new brand name. Each such search covers one mark in one jurisdiction.